An app's data, its logic and its links to outside APIs each have matching tools when Claude builds on Bubble. Data is served by `create_data_type`, `create_field`, `create_option` and `bulk_create_things`. Logic is served by `create_event`, `create_action`, `create_conditional`, `create_custom_state`, `create_global_expression` and `change_workflow_item_type`. API connections have `create_api_call` and `create_api_collection`. These twelve tools are part of the Bubble MCP, which is in beta and listed in the Claude marketplace.